**`/status` and a managed settings change that hasn't arrived**

`/status` is the Claude Code command that shows which managed source applies to your session. Managed sources are the ways an organization deploys settings, such as `managed-settings.json`. They reach a session that is already running on a delivery schedule, so restart before you diagnose a missing change. After the restart, compare the source that `/status` names with the one that your administrator edited. A mismatch means that a higher-priority managed source is in effect instead.